**How do I get the spreadsheet my Managed Agents session built?**

The agent says it finished my .xlsx, which is great, but it lives somewhere in the sandbox. How do I pull it onto my machine?

**Answer:** In Claude Managed Agents (beta), the agent saves output files under `/mnt/session/outputs/` in its sandbox. Fetch them through the Files API in two steps: list files using the session ID as `scope_id`, then download by file ID. In Python, with a `client` and your `session`:

```python
files = client.beta.files.list(scope_id=session.id, betas=["managed-agents-2026-04-01"])
for file in files:
    print(file.id, file.filename)

if files.data:
    content = client.files.download(files.data[0].id)
    content.write_to_file("/tmp/output.txt")
```

This saves the first listed file, so adjust the ID and destination path to suit yours.